**Nine matter categories and a 2–5 sentence summary**

Nine options classify a client matter in the ip-legal plugin of Anthropic's claude-for-legal repository: trademark clearance, trademark enforcement, DMCA, patent FTO (freedom to operate), patent infringement, IP clause review, OSS compliance, portfolio maintenance, and other. The chosen option carries a one-line rationale. Alongside it, two to five sentences explain the subject of the matter, its stakeholders, the stakes, and how it departs from the default posture. These are the "Matter type" and "Key facts" sections of the matter-workspace skill's `matter.md` template.